**How a Claude Code hook sees the plan awaiting approval**

Before Claude leaves plan mode in Claude Code, it writes its plan to a file, shows the plan, and requests the user's approval. A hook that runs on that tool call can read the plan's text as Markdown from the `plan` string and locate the file through the `planFilePath` string. The input may also include `allowedPrompts`, such as `[{"tool": "Bash", "prompt": "run tests"}]`, but that deprecated field has no effect, since Claude Code ignores it. The tool behind this approval step is named `ExitPlanMode`.